**Q: We can only evaluate Claude's thinking on a few workloads this sprint. Where is the payoff likely to be biggest?**

Pick the workloads whose answers depend on steps. Thinking, the reasoning Claude does before it replies, helps most with math, coding, analysis, and agent work. In each of those, the result comes from a series of steps, which is what thinking gives Claude room to work through.

So a bug fix, a multi-part calculation, an analysis of data, or an agent that works through a task belongs at the top of your list. Put lookups and short labels at the bottom: they gain little, and Claude thinks little about them. Thinking on the Claude API does not make every answer better.